**Q: I've got a folder full of episodes that all need the same cleanup. If I use the Descript plugin for Claude, does it just apply the edit to everything at once?**

Not all at once. The plugin's batch-edit-recordings does run a single edit across many recordings, but Descript's Claude marketplace listing says it tests the edit on the first recording before going further. After that test it runs the rest and reports links. Cleaning up every episode in a folder is one of the two examples the listing gives, and the other is making vertical versions of a series. For your folder, the order would be a test on one episode, then the same edit on the remaining ones, then the links.